**Q: Anthropic's Zero Trust for AI Agents guide mentions a rewind feature. I assume rewinding throws away both my code edits and the conversation together?**

It doesn't have to. The guide says you can restore code changes, conversation state, or both independently. The feature rests on checkpoints, which capture the state before each edit and so enable rollback to known-good states. You reach rewind by pressing Esc+Esc or by entering the command:

```
/rewind
```

The guide raises checkpoints in Phase 7 of its agent implementation workflow, the phase on safeguarding agent memory, directly after its advice on recovering from memory poisoning.